# Design Note: Wrapping the Claude Tunnels API in One Module

**Context.** Our internal tooling manages MCP tunnels through the Claude API. It currently calls the Admin API endpoints at `/v1/organizations/tunnels`. The Claude Tunnels API has superseded those endpoints, though they continue to be available during a migration window. We are moving to the newer paths, beginning with Archive Tunnel at `POST /v1/tunnels/{tunnel_id}/archive`.

**Constraint.** The Tunnels API is in research preview. Changes may arrive without any deprecation period, so we cannot count on a stretch of time in which old and new behavior overlap.

**Decision.** All tunnel requests go through a single module. If the preview changes, we edit one place rather than searching every script.

**Header handling.** The module sets headers for Archive Tunnel as follows:

| Header | Status | Our handling |
|---|---|---|
| `anthropic-beta` | Must carry `mcp-tunnels-2026-06-22` | Always sent, defined as one constant |
| `anthropic-version` | Optional string | Sent as `2026-10-21` |
| `anthropic-workspace-id` | Optional string | Sent only when the caller supplies a value |

Callers cannot omit the beta value, because the Tunnels API requires it on its requests.

**Migration plan.** The old Admin API calls move behind the same module first. We then switch them to Tunnels API paths while the migration window is still open, so that nothing depends on `/v1/organizations/tunnels` afterward.

**Safeguard.** Archiving a tunnel is irreversible, so the module's archive function asks the operator to confirm the tunnel ID before it sends the request.